Model requests stop going out, the conversation and the sandbox are still there, and nothing has been terminated. That is how a Claude Managed Agents session looks once its spend at public list rates (its list cost) has hit the hard cap known as the session budget. A client can recognize the situation from two values: the session status is `idle`, and the attached `stop_reason` is `budget_reached`.